A bakery owner who keeps her inventory scripts in a repository wants one shortcut in Claude Code and nothing more. She asks how little she can get away with building.

The answer is the minimal plugin pattern from the plugin-structure skill in Anthropic's plugin-dev plugin (claude-plugins-official repository): a single command with no dependencies. It takes two files. One is the manifest at `.claude-plugin/plugin.json`, holding just the `name` field, which is the one required field:

```json
{
  "name": "my-plugin"
}
```

The other is a command file in the `commands/` directory at the plugin root; the skill's example is `commands/hello.md`. Claude Code scans `commands/` for `.md` files automatically, so the manifest needs no custom path. The name should be kebab-case, meaning lowercase words joined by hyphens, and unique among installed plugins.